**I assumed the Commercial Legal plugin only handles NDAs. Does it do anything else?**

NDAs are only part of it. The Commercial Legal plugin, used in Claude Cowork, is one of twelve practice-area plugins for legal teams. It reviews three kinds of paper, vendor agreements, NDAs and SaaS subscriptions, against your playbook, and that playbook can be sales-side or purchasing-side. Beyond review, the plugin tracks renewals and cancel-by deadlines before they are missed, routes escalations to the right approver, and translates reviews into summaries that business stakeholders will read. It ships with skills such as `/review`, `/stakeholder-summary` and `/cold-start-interview`. If an admin manages plugins at your organization, it may not be available to you yet.